**`CLAUDE_CONFIG_DIR` with an Agent SDK session store**

Setting `CLAUDE_CONFIG_DIR` in `options.env` to a new, private temp directory keeps a fresh Claude Agent SDK session that uses a `SessionStore` (an external transcript mirror) from leaving a transcript on local disk. In TypeScript, also spread `process.env` into `env`, because the `env` option replaces the subprocess environment. A run resumed from the store deletes its local copy already and needs no such setting. Sign-in through a claude.ai login or a user-settings `apiKeyHelper` fails with `Not logged in` under a temp directory unless you authenticate the run another way.

```typescript
options: {
  sessionStore: store,
  env: { ...process.env, CLAUDE_CONFIG_DIR: tempDir }, // tempDir: new, private temp directory
}
```